**Design note: how Claude's memory is written and tidied**

Memory in the Claude apps lets Claude keep context from chats and bring it into later conversations and Cowork tasks. Free, Pro, Max, and Ultra accounts have it on by default on the web, Claude Desktop, and Claude Mobile, where the latest app version is needed.

*Writing.* Claude does not wait for a conversation to end and then summarize it. It stores memory as a set of individual topics during the chat, so a deadline mentioned as moved is already known in the next conversation. Claude saves on its own initiative, and saying "remember this" saves something directly. The user can review and edit the result in Settings at any time.

*Tidying.* On Pro, Max, and Ultra plans only, Claude runs a background review from time to time. The review links related notes, merges duplicates, and shifts outdated lines beneath a History heading within the same note. It never adds new facts. Pausing or resetting memory brings the review to a stop.

*Retention of removed lines.* Several time limits apply, and they are easy to confuse:

| Situation | Time limit |
|---|---|
| Lines removed by the review are kept, then deleted | up to 30 days |
| Window to ask Anthropic's support team for a restore | within 14 days |
| Kept lines after a pause or reset | usually deleted within a week |
| Copies remaining in Anthropic's systems, as with other deleted data | up to 30 more days, or longer where the law or safety policies require |

The restore window is shorter than the retention period, so a request must be made within 14 days even though lines may be kept longer.